# Configuration review: assumptions about Chat in a Claude Desktop on 3P rollout

An administrator submitted a plan for Claude Desktop on third-party (3P). It adds `"WebFetch"` to `disabledBuiltinTools`, provisions two servers through `managedMcpServers`, and leaves `allowedEgressHosts` unconfigured. The reviewer commented on four statements.

> "Disabling WebFetch affects tasks only."

Chat is affected too. `disabledBuiltinTools` and `builtinToolPolicy` work in Chat as they do in tasks and Code sessions, so this entry takes web fetch out of Chat conversations unless Web Fetch is routed through our own MCP server. The available variation concerns Code: an entry for a web tool can leave Code out or cover Code alone.

> "If we drop that entry later, fetch will work without an allowlist."

It won't. Every fetch is checked against `allowedEgressHosts`, and fetch is disabled while no allowlist is configured. The fetch runs in the app on the device, never in a sandbox. Routing Web Fetch through our own MCP server changes this, since that server fetches instead and the allowlist no longer applies.

> "Every tool call in Chat shows a prompt."

The managed servers carry the same tool permissions and approvals in Chat as in tasks, but three cases have no prompt. The built-in web search runs without one. Some read-only tools do as well in Claude Desktop 20.3155.0 or later. A plugin's mod can also skip the prompt when the tool it calls has no policy.

> "Chat needs its own kind of web search setup."

Chat offers the same search options as tasks and Code sessions, with the approval rules of tasks. Whether search works depends on our provider or on a configured search server.